# Design note: ordering a ZDR rollout around accepting the terms

For a platform that offers zero data retention (ZDR) on Claude to its customers (end customers), accepting the Platform Zero Data Retention terms can switch ZDR on broadly. The rollout has to be ordered so that end customers who aren't eligible don't receive it.

**Workspaces.** For an organization with Legacy ZDR, acceptance in the Verification Portal gives workspaces access with ZDR to the models the terms cover. That access reaches every workspace lacking 30-day retention in the organization that serves end customers, and the Default Workspace is among them. The workspace for ineligible end customers therefore has to be set up before their requests are sent to these models.

**Wider boundaries.** ZDR can span an entire AWS account on Amazon Bedrock, an entire project on Claude Models on Google Cloud (Google managed), or an entire subscription on Microsoft Foundry. It can start at any time after acceptance. Ineligible end customers who already use the covered models there should be moved before you accept, or immediately if acceptance already happened. Where Anthropic has given a later date for a model, that model's traffic can move by that date instead.

**Confirmation on cloud platforms.** Every cloud platform calls for a conversation with the Anthropic account team ahead of acceptance, because access might need their setup. Eligible traffic moves there, and ZDR is relied on, only after they confirm it's on. On Amazon Bedrock, an opt-in at AWS might also follow acceptance.

**The platform's own usage.** This goes in a third workspace, account, project or subscription. A company planning for Enterprise Frontier Safeguards uses a separate organization, which avoids a second traffic move. Since a new organization might lack Legacy ZDR at first, the account team helps plan it before creation.